**Giving a CI job what it needs to run plugin evals**

Evaluating a Claude Code plugin involves real model calls, so a CI machine must be able to authenticate before `claude plugin eval` can do its work. The runner must have Claude Code installed (v2.1.269 or newer), and the credentials must be present in the job's environment. Teams on a cloud provider set that provider's variables; another option is an API key supplied as `ANTHROPIC_API_KEY`.